**`Invalid permission rule ... was skipped` in Claude Code**

This message reports a permission rule that Claude Code skipped because it isn't shaped like `Tool` or `Tool(content)`. It appears in two places: the invalid-settings dialog shown when an interactive session starts, and the output of `claude doctor`.

```text
Invalid permission rule "Bash(ls) x" was skipped: Malformed Tool(content) rule. Rules take the form Tool or Tool(content) and must end at the closing ")"; parentheses inside the content are literal
```

To fix it, open the settings file listed with the message and rewrite the rule so that nothing follows its closing parenthesis, for example `Bash(ls *)` in place of `Bash(ls) x`.